Sofia wants each team's Claude Code cloud usage labeled by department. She added this line to the setup script of her Anthropic-hosted cloud environment, but the label never shows up in her backend:

```bash
export OTEL_RESOURCE_ATTRIBUTES="department=engineering"
```

The setup script is a separate Bash script that runs before Claude Code launches, and the variables it exports end with it. The value never reaches Claude Code.

`OTEL_RESOURCE_ATTRIBUTES` adds custom attributes to Claude Code's OpenTelemetry data, and for cloud sessions it must be set in the same place as the other `OTEL_*` variables. That is either the cloud environment's environment variables, the route that reaches Claude Tag sessions, or the `env` block of server-managed settings:

```json
{
  "env": {
    "OTEL_RESOURCE_ATTRIBUTES": "department=engineering"
  }
}
```

Sofia writes further labels as comma-separated key=value pairs, with any space in a value encoded as `%20`.